Provider guides supplement Anthropic's documentation for Claude Managed Agents self-hosted sandboxes (beta). Anthropic explains how to build a worker, the process that runs an agent's tool calls on your side, on any sandboxing platform. Eleven providers add guides specific to their own platforms: AWS Lambda MicroVMs, Blaxel, Cloudflare, Daytona, E2B, Fly.io, GKE Agent Sandbox, Modal, Namespace, Superserve, and Vercel.